**Q: We already have a working agent loop and want to make it run indefinitely and act without being prompted. Which building blocks go around it?**

Anthropic's guide "Building always-on agents" names five core primitives in the surrounding architecture: an event inbox, timers, memory, permissions, and an outbox. The event inbox is a durable list that every event source writes to. Timers cover follow-ups the agent sets for itself and recurring schedules. Memory maintains continuity across separate runs. Taken together, the primitives control when the agent wakes up, what carries over between runs, and how its work reaches the user, while the core loop stays the same as in other agents.